The prompt migration skill belongs to the Langfuse plugin for Claude Code. It takes an inventory of the prompts in a codebase and moves them to Langfuse, the open-source LLM engineering platform, with versioning and labeling. Hardcoded prompts end up in Langfuse's managed prompt system. A request such as "Migrate my hardcoded prompts to Langfuse" is one way to ask Claude for this work.